**WebFetch rules and Artifact tool reads (Claude Code)**

Artifacts are pages that the Artifact tool publishes on claude.ai. A bare `WebFetch` deny or ask rule, meaning the tool name with no `domain:` part, doesn't apply to Artifact tool reads in Claude Code v2.1.268 and later. A `domain:` rule does apply when it covers `claude.ai` or the `*.claudeusercontent.com` content host: as a deny rule it denies each read, and as an ask rule it prompts first. Examples:

```text
WebFetch(domain:claude.ai)
WebFetch(domain:*)
```

When a rule blocks a read, the denial names the rule.